Athena Intelligence is a startup whose product combines two parts: an AI-native workspace and an autonomous agent. Together they handle the repetitive, time-intensive parts of knowledge work. Its customers include Fortune 500 enterprises, law firms, financial services organizations, healthcare systems and government agencies. Brendon Geils is the company's founder and CEO, and Anthropic has published a customer case study describing how Athena uses Claude.